**400 error using compaction on a message thread**

*Q: My compaction config with custom `instructions` works on normal Claude API requests. On a message thread it returns 400. Why?*

Message threads (append-only conversations, beta header `message-threads-2026-08-12`) accept the threshold compaction edit in just one form: `pause_after_compaction` set to `true`, and no `instructions`. Any other form of `compact_20260112` returns a 400 error, including one with custom instructions or without the pause. Setting `trigger` is allowed:

```json
"context_management": {
  "edits": [
    {
      "type": "compact_20260112",
      "trigger": { "type": "input_tokens", "value": 100000 },
      "pause_after_compaction": true
    }
  ]
}
```

Threshold compaction is itself a beta, so send `compact-2026-01-12` too. This form is available on the Claude API, Claude Platform on AWS, and Claude in Microsoft Foundry.